Dishwashers, ovens and dryers each come with a PDF service manual, and an appliance-repair company wants technicians to ask questions and see which passage backs each answer. Its developer tested Claude by pointing existing OpenAI client code at the Claude API, liked the answers, and plans to ship that code unchanged.

That code runs on the OpenAI SDK compatibility layer, which lets an official OpenAI SDK call the Claude API. Anthropic intends the layer primarily for testing and comparing model capabilities and does not consider it a long-term or production-ready solution for most use cases. The shipped product belongs on the native Claude API, which Anthropic recommends for the best experience and the full feature set: PDF processing, citations, thinking and prompt caching. PDF processing and citations match this tool's needs directly.